**What comes back after a group is deleted?**

*I'm new to this and writing a test for our Claude Enterprise admin script. When I delete an RBAC group, do I get an empty response, or is there something I can assert on?*

You get a body to check. When the Claude API's Delete RBAC Group call succeeds, it answers with HTTP 200 and a `DeletedRBACGroup` object that has three fields: `type`, `rbac_group_id` and `id`.

```json
{
  "id": "rbac_group_012rppKaSVsmTo6NqRDXQXNF",
  "rbac_group_id": "rbac_group_012rppKaSVsmTo6NqRDXQXNF",
  "type": "rbac_group_deleted"
}
```

The `type` value is always `"rbac_group_deleted"`, so your test can compare against that string. For the identifier, assert on `rbac_group_id`, since `id` is deprecated and just repeats it. The RBAC (role-based access control) Groups API serves Claude Enterprise organizations only.